Azure Virtual Network is the private network option for Claude in Microsoft Foundry. You can add your Foundry resource to a private network in order to restrict network access to it. The step applies to the resource, which is the level of Foundry's hierarchy that contains security and billing configuration and holds your Claude deployments. It is optional: you do it when you want network access restricted.